Success in a SPIFFE federation test for the Claude API is recognizable from the credential that comes back. Once a workload has presented its JWT-SVID (its signed SPIFFE identity token) and Anthropic has accepted it under Workload Identity Federation, the exchange yields an Anthropic `access_token`. That token's value begins with the characters `sk-ant-oat01-`.